**Is catching 400s enough to detect a failed prefix check on Claude Haiku 5.5?**

No. The prefix check verifies that what was sent before a Claude Haiku 5.5 thinking block is unchanged: the `system` prompt, the `tools`, and the earlier messages. Failing it might result in a 400 error from the Messages API, and it might not. An error handler alone covers only one of those outcomes, and the absence of a 400 doesn't tell you that the check passed. Your code needs to identify and handle both cases. You can also avoid the failure at its cause by keeping conversations append-only: add new turns at the end, and leave the system prompt, the tool definitions, and previous messages as they were first sent.